**Mod panes in `claude -p` and Agent SDK runs**

A `claude -p` or Agent SDK run has nothing attached for a Claude Code mod to draw on, so a pane that the mod requests there doesn't appear. From a `command.run` hook, the mod should return `{ text }` instead. It can detect the situation in the result of `$.ui.open`, the call that opens a pane: `isPlaced` comes back `false`, and `reason` opens with `no-surface`.